The usage-reporting script at an event-photography marketplace gets nowhere. Its author reused the key that powers the site's captioning feature, a key limited to one workspace, and pointed it at the endpoint for Claude Code usage figures.

That key is the problem. The Claude Code Analytics API is part of the Admin API and requires Admin API credentials. Keys scoped to a single workspace, including workspace keys, don't work. Any of these does:

- a Console Admin API key
- an access token with the `org:admin` scope
- a personal or service account key scoped to the organization, which has the permissions of its user or service account

With a Console Admin API key stored in `ANTHROPIC_ADMIN_KEY`, the call becomes:

```bash
curl "https://api.anthropic.com/v1/organizations/usage_report/claude_code?\
starting_at=2025-09-08" \
  -H "anthropic-version: 2026-10-21" \
  -H "x-api-key: $ANTHROPIC_ADMIN_KEY"
```